Merely getting something working is not the goal when a high-likelihood or high-impact failure mode is under review. The researcher asks how a fix could also improve the project, and then asks which skill the solution would build: computational (learning a new analysis method), technical (mastering a challenging technique) or conceptual (reasoning through biological complexity). This pair of questions forms Phase 2, Upgrade Opportunities, of the Adversity Response Planning skill in Anthropic's Bio-Research plugin.